**Three checks after a `frame-src` error**

A freelance developer is placing a bakery's order-management website inside an MCP App in Claude. The website never appears in the app's `<iframe>`, and the developer console shows a Content Security Policy error that names `frame-src`, meaning Claude didn't allow the origin. She checks three things:

1. The origin entry in `frameDomains` has an accepted form.
2. The `_meta` object is on the content item.
3. Claude allows origins for her kind of connector.

The third check depends on how users get the connector. With a Verified listing in the Connectors Directory, the listing must allow the origin. Claude blocks the origin for a Community listing or a local server. For a custom connector, which a user adds by URL, the user must allow the origin in a conversation, and this is available to a limited set of organizations and not in every conversation.